Some of what Anthropic writes to your bucket under Enterprise Frontier Safeguards (beta) on Claude Platform on AWS is unreadable to your team, even though the bucket is yours. These are prompts, responses, and model reasoning that have been encrypted in Anthropic's format, known together as Sealed Safety Data. The workspace setting in the Claude Console that decides where Anthropic delivers them is **Sealed Safety Data storage**.